**A silent drop to standard speed**

No error appears when existing agents on a self-hosted Claude Managed Agents server lose fast mode; they just run at standard speed. Picture a server moved from `anthropic` to `bedrock`, where fast mode is off by default. Because the server has stopped accepting fast mode for the model, agents saved earlier fall back to normal speed even though they set `speed` to `"fast"`.